**Our services embed ngrok through its SDKs, some in Rust and some in Go. My understanding is that the Ngrok Agent Skills plugin covers SDK usage as well as ngrok.yml. Correct?**

Correct. The `ngrok-surfaces` skill in the Ngrok Agent Skills plugin, listed in the Claude marketplace, explains how to apply an ngrok endpoint and Traffic Policy on whichever surface the user is actually working in. Those surfaces include the agent CLI with `ngrok.yml` and the ngrok SDKs for Go, JavaScript, Python and Rust. Both of your languages are on that list, so the same skill applies to your Rust and Go services and to any configuration you keep in `ngrok.yml`.